The `tres-upload-tx-header-validation` skill, part of the TRES Finance plugin for Claude Code, gives the required header row for the TRES Finance bulk transaction CSV upload. The row is exact and its order is fixed. It holds 17 comma-separated display names, beginning with `Year` and ending with `Method ID`:

```
Year,Month,Day,Time,Organizational Wallet,Participating Wallet,Network,Direction,Financial Action,Asset Identifier,Amount,Fiat Value,Fiat Currency,Transaction Hash,Transfer ID,Function Name,Method ID
```